**Found some cache misses in our batch runs, so something must be breaking the cache, yes?**

*Our Claude prompt cache gets plenty of reads overall. The misses show up when batch requests run concurrently, and I'm about to hunt through the prompt for the culprit.*

There is probably no culprit to find. Misses that come from concurrent batch requests are not cache breakers, and they don't call for a fix. A real breaker is dynamic content sitting above the cache breakpoint, which defeats the cache and should be moved into the user turn. If your Claude prompt cache already reads well, it needs no changes: leave the prefix and the breakpoints as they are, and look for savings in another part of the workload.